**Decision guide: are Claude structured outputs available for your project?**

*Does the task call for them?* Structured outputs make Claude's response conform to a JSON schema that you supply in the request. Choose them when the answer has to arrive in the format of an API response, for example a JSON body that is ready to return from an endpoint.

*Which platform do you call Claude through?* The feature is stable on each of these:

- Claude API
- Amazon Bedrock
- Amazon Bedrock (bedrock-runtime)
- Claude Platform on AWS
- Claude Models on Google Cloud (Anthropic managed)
- Claude Models on Google Cloud (Google managed)
- Microsoft Foundry

*Which model do you use?* Look for its ID in the row for its family.

| Family | Model IDs that support structured outputs |
|---|---|
| Fable | `claude-fable-5-2`, `claude-fable-5-1`, `claude-fable-5` |
| Mythos | `claude-mythos-5-2`, `claude-mythos-5-1`, `claude-mythos-5`, `claude-mythos-preview` |
| Opus | `claude-opus-5-6`, `claude-opus-5-5`, `claude-opus-5`, `claude-opus-4-8`, `claude-opus-4-7`, `claude-opus-4-6`, `claude-opus-4-5-20251101` |
| Sonnet | `claude-sonnet-5-6`, `claude-sonnet-5-5`, `claude-sonnet-5`, `claude-sonnet-4-6` |
| Haiku | `claude-haiku-5-5`, `claude-haiku-4-5-20251001` |

Two of these IDs end in a date, `claude-opus-4-5-20251101` and `claude-haiku-4-5-20251001`, and the others carry no date suffix. A team that needs a schema-shaped API body from `claude-sonnet-5-6`, for instance, finds that model in the Sonnet row, and a team working with `claude-fable-5-2` finds it in the Fable row.